**`@modelcontextprotocol/server` 2.4.0 and `mcp` 2.3.0**

`@modelcontextprotocol/server` 2.4.0 is the TypeScript package version on which Anthropic ran its sample MCP server for receiving file uploads from Claude. That server was served with `createMcpHandler`. `mcp` 2.3.0 is the version used for the matching Python sample. Both samples use the SDK's low-level `Server` and implement File Uploads and Downloads (`io.modelcontextprotocol/files`), an experimental MCP extension, so later breaking changes are expected.

```ts
import { createMcpHandler, ProtocolError, Server } from "@modelcontextprotocol/server";
```